**I've been sending fixes to MCP for about six weeks and would love to help sort through incoming issues. How do I get triage access, and what else comes with it?**

Triage rights come with the Member role on the Model Context Protocol contributor ladder, defined in SEP-2148 (created 2026-01-15). A Member is an established, active contributor. Besides triage rights, Members get GitHub organization membership and become eligible to lead a Working Group or Interest Group.

The minimum timeline is 2-3 months of meaningful contributions, so six weeks falls short. That period is a floor and not a guarantee: advancement is discretionary, may take longer, and happens sooner only with explicit Core Maintainer approval and a documented rationale. SEP-2148 is Final and describes the design as accepted.